**Q: Can a user undo the read block I deploy in Claude Desktop? Could a cloned repo do it?**

A user can, but a repository's tracked settings can't. `blockReadsOutsideWorkingDirectories` limits reads outside the working directories in Code sessions, and it guards against content that steers Claude into the user's files. It doesn't guard against the user.

In their own Claude Code settings, a user can re-open any path, up to their whole home folder, with either of these:

* `sandbox.filesystem.allowRead`, which affects shell commands
* `permissions.additionalDirectories`, which affects both Claude's file tools and shell commands

A settings file that is tracked in a git repository can't re-open a path. Separately, two Claude Code policy keys can also weaken the block.